storefront-mcp-server, the reference MCP server for the hosted shopping agent in `anthropics/commerce-agents`, is started with one command:

```bash
python shopping-agent/managed-agents/storefront-mcp-server/storefront_mcp_server.py   # 127.0.0.1:8200/mcp
```

It then listens at `127.0.0.1:8200/mcp`, a loopback address. The server reads five environment variables for its settings: `STOREFRONT_MCP_HOST`, `STOREFRONT_MCP_PORT`, `STOREFRONT_MCP_USER_ID`, `STOREFRONT_MCP_SESSION_ID` and `STOREFRONT_MCP_MEMORY_FILE`.